A policy researcher had saved a prompt template from earlier models, and each version ended with a line telling Claude to "think carefully" before answering. After her plan's default became Claude Opus 5.5, she asked a colleague whether the line still helped. Anthropic recommends deleting both "think hard" and "think carefully" from prompts for Opus 5.5. Thinking is always on for this model, and Opus 5.5 decides how much to think from the request itself and from the effort level, the setting that controls how long it reasons. Anthropic reports that in its own testing, removing those lines made replies start sooner, with no clear drop in quality. She removed the line from her template and left the rest as it was.